Three kinds of restriction can stop working after a rollback of self-hosted Claude Managed Agents: a host list set on an environment, a change to a role's permissions, and a rule in your own authorization service that denies only part of a resource like a memory store. The first two must move to a firewall or identity provider. The third must be widened to deny the full resource, and before the rollback. The releases that need these changes are 0.18.0 and earlier.